**Q: If the API is overloaded while Claude Code is doing a web search, do I have to ask for the search again myself?**

Not right away. When a request from Claude Code's WebSearch tool hits an overloaded API, Claude Code retries it for you with backoff, which means it waits between attempts instead of resending immediately.

The retries don't guarantee success. If the call still fails after retrying, WebSearch returns an error result. An overload error from a WebSearch call therefore means that Claude Code already retried the request and it still didn't go through.